**Applying review findings to the working tree in Claude Code**

Having a review's findings written into the working tree once the review finishes became possible in Claude Code with release 2.1.152. The run surfaces suggestions of three kinds: reuse, simplification and efficiency. Typing `/simplify` in that release led to the same place, because it invoked this command. The command itself is `/code-review --fix`.